A product director at an education company is under pressure to pull a major feature forward by a quarter. He worries about what else would move if he did, and he would like to see the consequences before making the change official. The Dragonboat plugin in the Claude marketplace addresses this in its products and roadmaps area. According to its listing, teams can "plan roadmaps, with scenarios and ripple effects shown before you commit." A scenario is an alternative version of the plan, and ripple effects are the knock-on changes it causes elsewhere, so he could look at both first and decide afterward. The plugin works with live data from Dragonboat and the tools synced into it, and it requires a Dragonboat account with MCP enabled.